**Giving a Claude Code agent persistent memory**

Persistent memory for an agent is switched on through the agent's frontmatter, a capability that arrived with Claude Code 2.1.33. Three scopes are available to choose from, `user`, `project` and `local`. The field that enables it is called `memory`, shown here with local scope:

```yaml
memory: local
```